**`_meta.ui.permissions` when a view embeds sites**

`_meta.ui.permissions` is where an MCP App requests device features, but the request doesn't preserve them once Claude allows an embedded-site origin for a view. That view, and the sites it embeds, can't use the camera, the microphone, location or clipboard write. Plan for the loss to spread, even to views that embed nothing. For a directory connector (listed in the Connectors Directory), expect its other views to lose the features when the listing allows an origin. For a custom connector (added by URL), expect every view to lose them.